An amateur astronomy club lets members steer its telescope through an assistant on the Claude API. While a long exposure is running, nothing may move the mount. The developer's plan was to announce this in a mid-conversation operator message, on a model that accepts system messages, and rely on it:

```json
{
  "role": "system",
  "content": "An exposure is running. Read-only mode is on. Do not move the mount."
}
```

The message tells Claude about the new state, but a system message doesn't guarantee that Claude follows an instruction. A limit such as read-only mode has to be applied in the application code that runs the tools. Here, the code that executes the mount-movement tool checks whether an exposure is running and declines to act if so. The tool itself stays in the `tools` array, since removing it there would invalidate earlier thinking on models with preserved thinking.